The Bedrock, Vertex, Foundry, AWS and Google Cloud clients in the Anthropic C# SDK share four behaviours, and CLAUDE.md says a new platform client needs all of them. They null out the base client's environment-resolved `ApiKey`/`AuthToken` so these never reach a third-party host. URL rewrites keep scheme, host and port (`Uri.Authority`). Timeout, retries and headers come from `ClientOptions` rather than `HttpClient` defaults. Header and scheme casing follows what the provider expects.